# Design note: what a declared network does and doesn't protect in a Claude apps gateway deployment

**Context.** Claude Code's `gatewayInternalNetworks` managed setting, available from v2.1.268, lists public IPv4 blocks that an organization uses as its internal network. `/login` then accepts a Claude apps gateway in a listed block when the machine connects from that block.

**Scope of the change.** The setting alters the outcome only for gateways inside a listed block.

| Gateway address | Result at `/login` |
|---|---|
| Private | Works as it does without the key |
| Public, inside a listed block | Accepted if the `/login` checks for that block pass |
| Public, outside every listed block | Refused, as without the key |

Because private gateways need no declaration, the list may not overlap `10.0.0.0/8`, `172.16.0.0/12`, `192.168.0.0/16`, `127.0.0.0/8`, `169.254.0.0/16` or `100.64.0.0/10`.

**Decision 1: declare only space we control.** Membership in a block shrinks the set of people who can sign in, but it is no proof of where a machine sits. Were we to list a cloud provider's public range, every other tenant in it would clear the same test.

**Decision 2: enforce the boundary at the network.** Firewall or load balancer rules make the gateway unreachable from outside.

**Decision 3: repeat the blocks on the server.** The gateway's `access_control.allow_cidrs` carries the same blocks as the client setting.

**Decision 4: account for the frontend.** Any load balancer or ingress that belongs in `listen.trusted_proxies` is entered there. If it is missing, the gateway evaluates `allow_cidrs` using the frontend's own address, and the developer's address is never the one tested.